**Installing a project-enabled plugin, per clone or everywhere**

When a repository's settings turn on a Claude Code plugin that your machine lacks, you can install it for one clone or for every project you work in. Copy the plugin's key from `enabledPlugins`, which has the form `<name>@<marketplace>`, and open a shell in the project. The per-clone install must be repeated in each clone:

```shell
claude plugin install <name>@<marketplace> --scope project
```

Replacing the scope with `--scope user` reaches all your projects. Either way, the plugin becomes active in a new session, or in the current one after `/reload-plugins`.